**Q: What's the `assets/` folder in a skill for?**

In the skill-creator skill, a guide to building skills that ships in the financial-analysis vertical plugin of Anthropic's `anthropics/financial-services` GitHub repository, `assets/` holds files that Claude uses within the output it produces. They are not intended to be loaded into context. A skill is a package made of a required SKILL.md file plus optional bundled resources, and `assets/` is one of the optional resource directories, alongside `scripts/` and `references/`. The guide's rule for inclusion is that you add `assets/` when the skill needs files that will be used in the final output.